Anthropic's support team for Claude answers in writing, and each of its replies goes out by email as well as appearing in the support messenger. The email is sent to the address on the Claude account that the user was signed in with at the moment the conversation began. Someone who has both a personal and a work Claude account should therefore watch the inbox of whichever account was active when they first messaged support.